Three candidate labels are on the whiteboard at a board-game café, where a developer is packaging the house rules so Claude can answer table questions: `House Rules`, `house_rules` and `claude-house-rules`. None of them will do.

The package is an Agent Skill, and its label is the `name` field in the YAML frontmatter of `SKILL.md`. A `name` may contain only lowercase letters, numbers and hyphens. That rules out the first candidate for its capitals and space, and the second for its underscore. The third uses legal characters but contains `claude`, one of two reserved words; the other is `anthropic`. A `name` is also capped at 64 characters and cannot contain XML tags.

This frontmatter satisfies every rule:

```markdown
---
name: house-rules-2
description: Explains the café's house rules for board games. Use when a guest asks how a game is played at the café.
---
```